**How do I permanently shut off one of my organization's Claude API keys, and can I bring it back later?**

Call the Revoke API Key endpoint, which the Claude API reference lists in its beta organization section:

```
POST /v1/organizations/api_keys/{api_key_id}/revoke
```

Replace `{api_key_id}` with the ID of the key you want to disable. As for bringing it back, you can't. Revocation turns the key off for good and there is no undo, so check that the ID points at the right key before you send the request. Once the call takes effect, the key's `status` becomes `archived` and the Claude API refuses requests made with it.